A founder about to apply to an accelerator wants examples of young companies that built their products with an AI coding agent. Anthropic's guide "The Founder's Playbook: Building an AI-Native Startup" points to one in its list of founder stories, titled "How three YC startups built their companies with Claude Code." YC is Y Combinator, and the three companies are HumanLayer (F24), Ambral (W25) and Vulcan Technologies (S25). According to the guide, the story examines how these startups used Claude for two things: getting prototypes to market fast, and scaling AI-powered platforms with agentic coding workflows.